# Postmortem: a nightly job's move to Claude Models on Google Cloud (Anthropic managed)

**Background.** A nightly job had two parts, a Python script using the beta `AnthropicGoogleCloud` client and a step using the `ant` CLI. Both were meant to call Claude Models on Google Cloud (Anthropic managed). The job's environment exported `GOOGLE_CLOUD_PROJECT`, and the script passed `workspace_id` in code.

**Finding 1: the script reached the offering and the CLI step did not.** The SDK client looks for the project in a fixed order: the `project` argument, `ANTHROPIC_GOOGLE_CLOUD_PROJECT`, `GOOGLE_CLOUD_PROJECT`, and finally the project from Application Default Credentials if the credential type carries one. The script found its project at the third step. The CLI is stricter about choosing this offering at all. It does so when the project, the workspace ID or the location is set, and it does not count `GOOGLE_CLOUD_PROJECT`, the base URL (`--google-cloud-base-url`) or the two together.

*Fix:* the step now passes `--google-cloud-project` and `--google-cloud-workspace-id`. The flag `--google-cloud-location` would also have triggered the switch.

**Finding 2: a 404 `not_found_error` for `claude-mythos-5-2`.** Claude Mythos 5.2, 5.1 and 5 (`claude-mythos-5-2`, `claude-mythos-5-1`, `claude-mythos-5`) have limited availability, and the team's Anthropic organization had no access. A request for any model outside the organization's access returns this error.

*Fix:* the entry was removed from the job.

**Finding 3: a deprecated model in the rotation.** The job listed `claude-opus-4-5-20251101`, the dated ID of Claude Opus 4.5, which is deprecated. The other dated ID in the file, `claude-haiku-4-5-20251001` for Claude Haiku 4.5, was correct. Because the offering follows the Claude API's lifecycle schedule, the Claude API's deprecation dates govern Claude Opus 4.5 here too.

*Fix:* a task was opened to replace Claude Opus 4.5.